**EFS storage on Google Cloud by the numbers**

A handful of figures govern customer-owned storage, the part of Enterprise Frontier Safeguards (EFS, in beta) that keeps Sealed Safety Data in your own Google Cloud bucket.

**Two** permissions are what your organization's policies must give before the setup file is applied: creating the file's resources, and granting Anthropic access to the bucket.

**15 minutes** is how long to allow for a policy change to take effect.

**May 3, 2024** is the date from which new Google Cloud organizations have domain-restricted sharing on by default. That setting confines IAM grants to the organization's members. Until the required accounts are allowed, an apply fails with an error such as "One or more users named in the policy do not belong to a permitted customer."

**28 days** is the age after which the bucket's own lifecycle rules delete an object of Sealed Safety Data.

**One day**, at the least, passes between that deletion and permanent removal.

**0** is the value that `constraints/storage.softDeletePolicySeconds` has to allow. Its neighbor, `constraints/storage.retentionPolicySeconds`, must not apply to the project at all.

**Three** values in the Claude Console's **Connect storage** dialog are fixed after **Continue**: the project number, the bucket name and the region. The name should be new and unlikely to be taken. The region stays `us-east5` unless you select another, and it has to be one that `constraints/gcp.resourceLocations` allows. Changing any of the three takes deleting the storage destination and reconnecting it.